Mei, a machine learning engineer, opens the model list in Claude Code to select Claude Fable 5.1:

```
/model
```

She can't pick it, so she considers editing her local configuration to force that model.

That workaround would fail. Mei's organization has Zero Data Retention (ZDR) enabled for Claude Code on Claude for Enterprise. Claude Fable 5.2, Fable 5.1 and Fable 5 are Covered Models that require data retention by default, and the Covered Models policies determine whether a ZDR organization may use them. Where the organization can't, the `/model` picker either leaves these models out or shows them as disabled. The server also rejects requests for them regardless of client configuration. Mei can choose a model that remains available under ZDR instead, such as Opus 5.5 with `/model claude-opus-5-5`.